**How does the "You at the front" exercise in AI Fluency for Scientists work?**

In this beta Claude Academy course, you first step away from Claude and spend five minutes writing rough notes on how your job might change over the next year if you used AI well. Next, without showing your notes, you ask Claude in your course chat:

```
Based on what you know about my work, how might my job change over the next year, if I used AI well? Give me five ideas, one line each.
```

The course expects those five ideas to be sensible but likely close to what Claude would tell anyone in your field. Finally, you paste your notes into the same chat and ask Claude whether they give it new ideas and how it would build on yours.